A procurement manager named Helen pastes supplier agreements into a prompt and asks Claude to "look this over." She worries that a serious problem buried in a clause could slip past such a loose request.

Role prompting fits here: the prompt tells Claude whose perspective to take. As recorded in the evaluation set of the Claude Cookbook guide "Retrieval augmented generation" (published July 2, 2024, and reflecting the Claude models of that time), using XML tags to supply a specific role context, such as General Counsel, helped Claude catch critical legal issues and risks in contract analysis that might otherwise be missed. XML tags are angle-bracket labels that mark off a part of the prompt.

Helen rewrites her request so that a tagged part states that Claude is acting as her company's General Counsel, and she then asks for an analysis of the agreement's legal risks.